`discovery` is a component of the groundcover plugin for Claude, which is listed in the plugin marketplace on claude.com for investigating production issues with authorized groundcover observability data. The component discovers groundcover fields, values, entities, metrics, and signal shape, and it does so before a precise read-only query is written. Its listed uses include unfamiliar data, custom attributes, and infrastructure-specific telemetry.